Whenever the weekly bulk review of bike-repair tutorials starts, the same company's live help widget begins hitting rate limits. The two products use one model and belong to one organization, but the developer thought background agent work had a separate allowance.

It doesn't. The review is a workflow run, an execution of a program that an agent writes to run many agents, from dynamic workflows in Claude Managed Agents (beta, header `managed-agents-2026-04-01`). Every thread in the run makes model requests, and these count toward the organization's Messages API rate limits for the model that thread uses, together with all its other traffic. Up to 64 threads can work at once, a number the API doesn't guarantee.

There are two remedies: leave room for a run within the existing limits, or request higher limits.